Twenty results by default, never more than 100, starting from position 0 unless the caller skips ahead: these are the paging bounds for list tools in the Node/TypeScript MCP server guide of Anthropic's mcp-builder skill. That guide is only for projects already depending on v1 of `@modelcontextprotocol/sdk`. A Zod schema enforces the bounds through the integer fields `limit` and `offset`.

```typescript
const PaginationSchema = z.object({
  limit: z.number()
    .int()
    .min(1)
    .max(100)
    .default(20)
    .describe("Maximum results to return"),
  offset: z.number()
    .int()
    .min(0)
    .default(0)
    .describe("Number of results to skip")
});
```